# Reading Unfamiliar Java Code: Which Platform Does This Backend Class Reach?

Suppose you inherit a codebase built on the Anthropic Java SDK and find a class whose name ends in `Backend`. Such a class is a platform-specific implementation that connects the client to a cloud platform, and its name tells you which one. Every class below can be created with either `fromEnv()` or `builder()`.

**`BedrockMantleBackend`** comes from `com.anthropic:anthropic-java-bedrock` and targets the `bedrock-mantle` endpoint of Amazon Bedrock.

**`BedrockBackend`** lives in that same `com.anthropic:anthropic-java-bedrock` artifact but targets the `InvokeModel` API on the `bedrock-runtime` endpoint. The build file alone therefore cannot tell you which Bedrock endpoint is in use. You have to look at the class.

**`FoundryBackend`** means Microsoft Foundry, and the build should declare `com.anthropic:anthropic-java-foundry`. Expect to see `FoundryBackend.fromEnv()` or `FoundryBackend.builder()`.

**`VertexBackend`** points to Claude Models on Google Cloud (Google managed), supplied by `com.anthropic:anthropic-java-vertex`. If the code calls `VertexBackend.fromEnv()`, look in the deployment for `CLOUD_ML_REGION` and `ANTHROPIC_VERTEX_PROJECT_ID`. That method authenticates with Application Default Credentials.

**`GoogleCloudBackend`** is the other Google Cloud option, Claude Models on Google Cloud (Anthropic managed). It is in beta and ships in `com.anthropic:anthropic-java-google-cloud`. A call to `GoogleCloudBackend.fromEnv()` picks up `ANTHROPIC_GOOGLE_CLOUD_WORKSPACE_ID`, `ANTHROPIC_GOOGLE_CLOUD_PROJECT`, and Google Application Default Credentials.

The lookup also works from the variables. Finding `CLOUD_ML_REGION` in a manifest suggests the Google managed offering and `VertexBackend`, whereas `ANTHROPIC_GOOGLE_CLOUD_WORKSPACE_ID` suggests the Anthropic managed offering and the beta `GoogleCloudBackend`.